Giving a user access to one workspace through the Claude Admin API takes three values: the workspace ID, the user ID, and a workspace role such as `workspace_developer`. In a Claude Console organization, export an access token as `ANTHROPIC_AUTH_TOKEN` and clear `ANTHROPIC_API_KEY` beforehand. The result can be checked by reading each member's `user_id` and `workspace_role`. The Python methods are `client.organization.workspaces.members.add` and `client.organization.workspaces.members.list`.

```python
client = anthropic.Anthropic()
workspace = "wrkspc_01JwQvzr7rXLA5AGx3HKfFUJ"

client.organization.workspaces.members.add(
    workspace,
    user_id="user_01WxYzAbCdEfGhJkMnPqRsTu",
    workspace_role="workspace_developer",
)

for member in client.organization.workspaces.members.list(workspace, limit=10):
    print(f"{member.user_id}: {member.workspace_role}")
```